**I manage a small online shop and I'm not the developer. What would the merchant agent from Claude for commerce actually put in front of me?**

Expect a daily digest of what needs attention, such as low stock, slow-moving items, and order exceptions. If you supply material, the agent can use it to improve listing content and fix catalog data. It also drafts marketing campaigns, including audiences, placements, and budget.

Five skills organize the work: performance insights, inventory and operations, catalog and listings, pricing and promotions, and marketing campaigns. Any edit it proposes is staged for you to preview and approve outside the chat. Claude for commerce is open-source reference code, so a developer must fork it and connect it to your store's systems first.